A pub-quiz company booked events through September 2026, and its question generator called `claude-opus-4-1-20250805` on the Claude API. In mid-June the developer wanted to know whether the generator could be left alone until the season ended.

It could not. On June 5, 2026, Anthropic announced the deprecation of Claude Opus 4.1, the model behind that ID, and scheduled its retirement on the Claude API for August 5, 2026. The date fell in the middle of the quiz season, two months after the announcement.

The recommended migration target was Claude Opus 4.8, whose model ID is `claude-opus-4-8`. The developer's job was to replace `claude-opus-4-1-20250805` with `claude-opus-4-8` in the generator's requests and try a few quiz rounds on the new model before August 5.